**Should I pass a version ID when I remove the stragglers under `media/`?**

*I normally delete specific versions so that a prefix is really empty. We're on Claude Platform, getting an EFS bucket ready so that we can delete its storage destination.*

Leave the version ID out. In an Enterprise Frontier Safeguards (EFS, beta) Amazon S3 bucket, objects that remain under `slab/` or `media/` should be deleted without one. Do it only after a few days have passed since the retention period ended for the last data sent there, because deleting earlier loses data.

The prefixes aren't empty at that moment, since old versions and delete markers count too. The bucket's lifecycle rules clear them, which takes at least 3 days after each delete. Wait for that, then delete the destination.